Trying a sample and supplying a redacted CSV are two of the four routes for getting data into one Claude marketplace plugin that helps prepare Salesforce pipeline reviews. The remaining two routes are connections: one through the plugin's included Salesforce server and one through the CLI. The plugin offering these four choices is Sales Analytics Agent.